OnePay is an integration listed in the Claude marketplace at claude.com/marketplace/plugins/onepay. It connects Claude to a user's OnePay accounts, and its tagline reads "Get answers about your OnePay accounts from Claude." The listing gives the aim of the connection as helping the user better understand their finances, and it offers an "Add to Claude" link for adding the integration.